The content and session endpoints of Anthropic's Compliance API (chats, messages, files, local sessions, and remote sessions) serve Claude Enterprise content only. Claude Console workloads, and Claude API workloads authenticated with an API key, are visible in a narrower way: their administrative and resource events appear in the Activity Feed, the API's event log, while their prompt text and model responses are not exposed. The exception is a flagged message that the Safety Cases API returns.